Copy-pasting scripts into the Claude web app and swapping out methods was the whole method behind a prototype that beat established consulting firms to a contract with Virginia's governor's office. According to CEO Tanner Jones, all of it was made with Claude in the period before Claude Code. Jones and co-founder Aleksander Mekhanik had it built by May 1, 2025, as the prototype of the first product from their regulatory-analysis startup, Vulcan Technologies.